**Our org turned on 1Password for Claude. I have the Claude Chrome extension, so I figured that's all I need, but where does it actually show up?**

The extension alone isn't enough. After a Team or Enterprise organization enables 1Password for Claude, eligible users see the integration in Claude Desktop. Four pieces of software have to be installed, and they have to be on a Mac: the 1Password desktop app, the 1Password browser extension, Claude Desktop, and Claude in Chrome. Check which of those you're missing. With the setup in place, 1Password fills credentials directly on the page during tasks that need a sign-in, so Claude never sees your password or one-time code. The help article "Get started with 1Password for Claude" covers setup details and requirements.